Threshold compaction on Claude Platform is eligible for zero data retention, abbreviated ZDR. The eligibility carries a condition: restrictions apply to Covered Models. The feature itself is a beta that summarizes older conversation context on the server when input tokens reach a set threshold, and its ZDR status applies to `/v1/messages` requests that use `context_management`.